Reviewing logs, a security-minded maintainer named Ravi sees that a pull request was refused over a harmless-looking commit titled `Fix off-by-one`.

The `open_pull_request` tool in the Sentry autofix quickstart (anthropics/claude-quickstarts) returns an error that a commit "would close or resolve an issue" when its message has fix, close or resolve followed by an issue reference. A hyphenated word that Sentry would read as a short ID triggers it too, which is what happened with `off-by-one`. A short ID is an issue label such as `SHOP-1A`.

The agent prompt asks for other verbs, so such a message is either a slip or an injection. The agent recreates the commits on a new branch. If the error keeps recurring, Ravi should read the Sentry event for injected text.